# How to list a workspace's rate limits on Claude Platform on AWS with curl

These steps build a request to the beta List Workspace Rate Limits endpoint of the Claude API, as it is called on Claude Platform on AWS.

1. Set `AWS_REGION`. The region is part of the hostname, `aws-external-anthropic.$AWS_REGION.api.aws`, and it appears again in the signing option.
2. Set `WORKSPACE_ID` to the ID of the workspace whose limits you want. It fills the path `/v1/organizations/workspaces/$WORKSPACE_ID/rate_limits`.
3. Turn on AWS SigV4 request signing with `--aws-sigv4 "aws:amz:$AWS_REGION:aws-external-anthropic"`. The last field, `aws-external-anthropic`, is the signing service name.
4. Give curl the access key and secret key through `--user`, joined by a colon. SigV4 signing takes the place of the `Authorization: Bearer $ANTHROPIC_API_KEY` header used at `api.anthropic.com`.
5. Pass the AWS session token as a header named `x-amz-security-token`.
6. Add the `anthropic-workspace-id` header with the value of `ANTHROPIC_AWS_WORKSPACE_ID`. This header is sent in addition to the workspace ID in the path.

The assembled command is:

```bash
curl https://aws-external-anthropic.$AWS_REGION.api.aws/v1/organizations/workspaces/$WORKSPACE_ID/rate_limits \
    -H 'anthropic-version: 2026-10-21' \
    --aws-sigv4 "aws:amz:$AWS_REGION:aws-external-anthropic" \
    --user "$AWS_ACCESS_KEY_ID:$AWS_SECRET_ACCESS_KEY" \
    -H "x-amz-security-token: $AWS_SESSION_TOKEN" \
    -H "anthropic-workspace-id: $ANTHROPIC_AWS_WORKSPACE_ID"
```

A successful response holds a `data` array of `workspace_rate_limit` entries. With no query parameters, those entries cover only the groups where the workspace has at least one override of its own. Because `limit` is omitted, every matching entry arrives in a single page and `next_page` is `null`.